**I manage an engineering team. My guess is that once individuals get good at Claude Code, the hard part is the team itself. Did HumanLayer see that too?**

It did. Anthropic's November 2025 article on YC startups reported a pattern that HumanLayer discovered: once an engineer masters Claude Code, the productivity gains are so substantial that the real challenge becomes organizational, namely scaling those workflows across entire teams. HumanLayer's Dexter Horthy said that having multiple people on a team shipping AI-written code creates "a completely different type of problem." He called it "a communication, collaboration, tooling, and management problem" and added: "You have to rewire everything about how your team builds software."